**Recipe: keep an older Python script on no-thinking behavior until its retest**

**Problem.** A nightly script tags product reviews through the Claude Messages API. It was written and tested without thinking (Claude's reasoning ahead of an answer), and nobody can rerun its tests this month. That situation is a valid reason to leave thinking off, and the reason expires once the code can be tested again.

**Solution.** The script alternates between two models, so it stores each model's accepted value and looks it up. This uses the Anthropic Python SDK:

```python
client = anthropic.Anthropic()

THINKING_OFF = {
    "claude-haiku-5-5": "disabled",
    "claude-sonnet-5-5": "between_tools",
}

def tag_review(model, prompt):
    response = client.messages.create(
        model=model,
        max_tokens=1024,
        thinking={"type": THINKING_OFF[model]},
        messages=[{"role": "user", "content": prompt}],
    )
    for block in response.content:
        if block.type == "text":
            print(block.text)

tag_review(
    "claude-haiku-5-5",
    "Tag this review as positive or negative. Reply with the "
    "tag only: The kettle leaked on day two.",
)
```

**What to expect.** Claude Haiku 5.5 and Claude Sonnet 5.5 do no reasoning first under these settings. Each begins the answer at once (or the first tool call, in a request with tools), and the response carries no reasoning blocks. On Claude Sonnet 5.5, progress updates still use thinking blocks.

**Effort remains in play.** The effort setting applies to the text and tool calls even with thinking off. It also limits the recipe: both models allow thinking off only at `high` effort or lower. Adding Claude Opus 5 means the entry `"claude-opus-5": "disabled"`, under the same limit.